To have an agent pick out which Playwright tests are failing, which are flaky (passing on some runs and failing on others), and which are slow, a team can turn to a plugin in the Claude marketplace. Its listing says the agent can run the tests on a parallel test-running service and identify those three categories. The service is Endform, and the plugin that provides this is the Endform plugin, found at claude.com/marketplace/plugins/endform.